Suppose a team built on Claude Mythos 5 and now sees that Claude Mythos 5.2 is the current Mythos model. Two questions follow: is Claude Mythos 5 still active, and how long is it committed to stay available? Its overview lists the status as Active (verification required) and retirement as not sooner than June 9, 2027. The Claude Platform page dedicated to these two questions, for this model and for the others, is https://platform.claude.com/docs/en/about-claude/model-deprecations, titled "Model deprecations".